**Advisor tool call frequency when the system prompt says nothing**

The advisor tool (type `advisor_20260301`, beta in the Claude Messages API) lets an executor, the faster model doing the task, consult a higher-intelligence advisor model mid-generation. When the system prompt gives no steering about this tool, the executor tends to call it less often than it should in some domains. Coding tasks are where the shortfall is most pronounced. Anthropic supplies a suggested executor system prompt for coding work to correct the pattern.